**Formatting requirements in the earnings-analysis quality checklist?**

Six items make up the formatting part of the checklist in the earnings-analysis skill, found in Anthropic's anthropics/financial-services repository. Page 1 needs a summary box and key bullets. All tables need source lines, and all figures must be numbered and captioned. The estimates table has to show old vs. new values. Between 8 and 12 charts should be embedded throughout the document. Finally, the report should run 8-12 pages, which the checklist glosses as "not too long, not too short". These points are verified before the earnings update is published.